The thinking-off option of the Claude Messages API trades quality for economy. With it, Claude answers without reasoning first, which uses less time and fewer tokens on short, routine tasks. On tasks that take several steps, the results get worse. As a speed measure it has a clear threshold: a developer should first run the short task at `low` effort, measure it, and turn thinking off only if it is still too slow.